**How to avoid missing a Safety Case or Safety Notice on Google Cloud**

A platform that offers Claude to end customers with Enterprise Frontier Safeguards (EFS, in beta) on Google Cloud needs to watch two prefixes in every EFS bucket: `review-cases/` and `review-notices/`. Each prefix takes its own command, and both send `OBJECT_FINALIZE` events to the same topic, `efs-cases`. The mechanism is Cloud Storage's Pub/Sub notifications, which first need `pubsub.googleapis.com` turned on in the project that holds the bucket.

```bash
gcloud services enable pubsub.googleapis.com --project=BUCKET_PROJECT_ID

for PREFIX in review-cases/ review-notices/; do
  gcloud storage buckets notifications create gs://YOUR_BUCKET \
    --topic=efs-cases --event-types=OBJECT_FINALIZE \
    --object-prefix="$PREFIX" --project=BUCKET_PROJECT_ID
done
```